**Pagination, tabs and session cleanup in Claude Code browsing**

Automated browsing involves routine housekeeping: results can be spread across multiple pages, browser tabs have to be managed, and sessions need to be cleaned up. For Claude Code, a plugin in the Claude marketplace handles pagination, tab management and session cleanup automatically as part of controlling a browser through natural language. That plugin is Stagehand, which is powered by Browserbase.